**Why per-user Claude Tag numbers don't match `/summaries`**

Adding up Claude Tag activity in Slack across individual users does not reproduce the Claude Tag counts from `/summaries`. The gap comes from Slack users without a linked Claude account, whose activity is recorded only in the `/summaries` counts. Per-user data covers people who have linked an account. That data sits in the optional `claude_tag_metrics` field, which is absent on deployments lacking Claude Tag reporting. Claude Enterprise organizations get it from the Claude API's beta List User Activity endpoint (`GET /v1/organizations/analytics/users`), using a key with the `read:analytics` scope.